**Raising the output limit for thinking triggers an SDK refusal**

To give Claude room for both reasoning and a long answer, a developer sets a much higher output limit, and now the Claude SDK won't accept the call. The cause is the possible duration: a non-streaming request that might run past 10 minutes can be blocked by the SDK, with a threshold defined per SDK. The large `max_tokens` value can stay. Turn on streaming, then use the SDK's helper to gather the final message.